# Worked example: starting a Claude Code scheduled task from an alert

A team wants Claude Code to begin investigating whenever production raises an alert. They use a cloud scheduled task (formerly called a routine), which is a saved prompt, repositories and connectors that run automatically. Cloud scheduled tasks in Claude Code are in research preview and are available on Pro, Max, Ultra, Team and Enterprise plans. The team has already added an API trigger on the web and copied the task's URL and bearer token.

The call is a POST to the task's `/fire` endpoint, with the token in the `Authorization` header:

```bash
curl -X POST https://api.anthropic.com/v1/claude_code/routines/trig_01ABCDEFGHJKLMNOPQRSTUVW/fire \
  -H "Authorization: Bearer sk-ant-oat01-xxxxx" \
  -H "anthropic-beta: experimental-cc-routine-2026-04-01" \
  -H "anthropic-version: 2023-06-01" \
  -H "Content-Type: application/json" \
  -d '{"text": "Sentry alert SEN-4521 fired in prod. Stack trace attached."}'
```

Both `trig_01ABCDEFGHJKLMNOPQRSTUVW` and `sk-ant-oat01-xxxxx` are placeholders. Left as they are, they produce a `401` authentication error, so the team swaps in the URL and token that they copied.

The `text` field is optional. It carries context for this one run, here the alert body, and the task receives it alongside its saved prompt. Nothing parses the value. If the alerting tool put a JSON document into `text`, the task would see that document as a literal string.

On success the endpoint answers with the new session's ID and address:

```json
{
  "type": "routine_fire",
  "claude_code_session_id": "session_01HJKLMNOPQRSTUVWXYZ",
  "claude_code_session_url": "https://claude.ai/code/session_01HJKLMNOPQRSTUVWXYZ"
}
```

The on-call engineer opens `claude_code_session_url` in a browser. From there she can watch the run in real time, review the changes, or continue the conversation by hand.